A revenue accountant must choose items from thousands of sales orders and also from a year of weekly reviews. He wonders whether the same picking method suits both.

The sox-testing skill in the Finance & Accounting plugin of Anthropic's anthropics/knowledge-work-plugins repository assigns them different methods. Random selection is the default for transaction-level controls. It generates random numbers to select specific items from the population, with coverage across the full period. Systematic selection is for periodic controls. It selects items at fixed intervals from a random start point, with representation across all sub-periods.

His sales order control works at the transaction level, so those items are drawn at random and checked for spread over the whole testing period. The weekly review is periodic, so it gets a random starting week and a fixed interval after that. The sample header records the choice on the line `Selection method: [Random/Systematic/Targeted]`.